The maintainer of a game studio's tools repository, Farida, wants contributors to get a set of Claude Code plugins that belong together. The studio already publishes them as a bundle: one plugin with the others as its dependencies. She is unsure which name goes in the settings.

To roll out a bundle of plugins with dependencies, she puts the bundle plugin itself in `enabledPlugins`, the key that names plugins to enable. Entries take the form `plugin-name@marketplace-name`, where the marketplace is the catalog that lists the plugin:

```json
{
  "enabledPlugins": {
    "studio-bundle@your-marketplace": true
  }
}
```

In a repository's `.claude/settings.json`, this entry doesn't install anything by itself. Once the marketplace is registered, each contributor runs `claude plugin install <name>@<marketplace> --scope project`, unless a local `directory` or `file` marketplace lists the plugin with a relative-path `source`.